Retrying refused batch requests, the pattern of finding `refusal` results in a Claude batch and sending them to another model in a second batch, has stable status on these platforms: the Claude API, Amazon Bedrock, Amazon Bedrock (bedrock-runtime), Claude Platform on AWS, Claude Models on Google Cloud (Anthropic managed), Claude Models on Google Cloud (Google managed) and Microsoft Foundry.